GREEN, YELLOW or RED, with one sentence of reasoning, is the triage result near the top of the memo, and a disclaimer comes before it. According to that disclaimer, "no obvious blocking patents" means the triage found none, not that the product is clear. Infringement is strict liability, it notes, and damages triple when infringement is willful. A formal freedom-to-operate opinion needs registered patent counsel to run a comprehensive search, construe the claims fully and analyze infringement element by element. This opening is fixed in the memo template of `fto-triage`, a skill in the ip-legal plugin of Anthropic's claude-for-legal repository.